Months ago, Ravi hard-coded a dated beta string into his PHP client wrapper. He has since upgraded the SDK, and the user records coming back no longer line up with the fields that the SDK's classes define.

The pinned string is the likely cause. As of Anthropic PHP SDK version 1.18.0 (2026-12-07), passing `user-profiles-2026-08-18` or `user-profiles-2026-09-04` to the beta user profiles resource returned that older format, and the SDK's types did not describe it.

Ravi should remove either value from his wrapper. In 1.18.0 the beta user profiles resource sent no beta value by default, and its types had the same fields as the generally available resource plus `policy_attestations`. If he needs to read or write `policy_attestations`, the beta value to pass is `platform-efs-attestation-2026-11-05`.